Changing one header out of several on a Claude Tag Bundle credential means resending them all, each with its value. An update swaps the entire `auth` object for the `bearer` type, so the `headers` list that you send is the one that remains. The `basic` type works the same way: supply both `username` and `password`. This whole-object replacement applies to those two types in the Claude Tag API, which is in beta and limited to Claude Enterprise organizations.